Marco, a designer who is learning to code, scrolls through long sessions afterwards to copy the teaching points into his notebook. He wants to know what to look for so that he can tell lessons apart from ordinary output.

With Anthropic's learning-output-style plugin installed, Claude is instructed to present educational insights in a fixed block:

```
`★ Insight ─────────────────────────────────────`
[2-3 key educational points about the codebase or implementation]
`─────────────────────────────────────────────────`
```

The block opens with a header line carrying a star and the word "Insight". It contains 2-3 key educational points about the codebase or implementation, and it closes with a horizontal rule line. These insights come in addition to the plugin's interactive learning, in which Claude asks the user to write code. Marco can scan for the `★ Insight` header to find them.